# Code Review: A Request Helper Written with the Anthropic Java SDK

The pull request adds a helper that enlarges the token limit of a Claude API Messages request and attaches a header. `headerName` and `headerValue` arrive from an incoming HTTP request to the service.

```java
MessageCreateParams enlarge(MessageCreateParams params,
                            String headerName, String headerValue) {
    params.toBuilder()
        .maxTokens(2048L)
        .putAdditionalHeader(headerName, headerValue)
        .build();
    return params;
}
```

**Comment 1: the result of `build()` is discarded.** Request and response objects in the Anthropic Java SDK are immutable, and they come without setters. `toBuilder()`, available on most of these classes, yields a builder from an instance so that you can produce a modified copy. Edits to that builder never reach an object that was built earlier, so this helper returns `params` with its original limit. Return the new object instead.

**Comment 2: callers control the header.** `putAdditionalHeader()` sets an undocumented header. A value given to any `putAdditional` method can override one that the client sets, headers included, and if the builder already holds that name, the SDK can send the two values together. These methods are meant for trusted input only, for security reasons. An outside caller's strings don't qualify, so remove both arguments.

```java
MessageCreateParams enlarge(MessageCreateParams params) {
    MessageCreateParams modified = params.toBuilder()
        .maxTokens(2048L)
        .build();
    return modified;
}
```

**Comment 3: the planned follow-up won't work as described.** The description proposes the same `toBuilder()` treatment for `ContentBlockParam`. That class is a union, and unions in this SDK provide neither `toBuilder()` nor a builder. Create a new instance through one of the static methods, such as `ContentBlockParam.ofText()`.